# Comparing four security listings on Claude Marketplace

Claude Marketplace is where teams find partner tools and services for getting more from Claude. Among the security products Anthropic announced there on November 4, 2026, four can be told apart by asking what each one examines and what the team gets back. The descriptions below follow Anthropic's announcement.

| Product | What it examines | Method | Help for the team |
|---|---|---|---|
| Checkmarx One | Code | Rules-based analysis paired with AI reasoning | Prioritizing findings and fixing them before code ships |
| Rubrik Code Guardian | A secure copy of GitHub or Azure DevOps repositories | Review by frontier AI models from Anthropic for multi-step attack paths | Ranking issues by severity and turning confirmed critical ones into tracked tickets |
| Chainguard Harness | The live app, built from source in an isolated microVM (a small virtual machine) | Probing for exploitable vulnerabilities | Fixing what Claude finds, with custom remediation recommendations for reproducible vulnerabilities |
| Cyera Agent Guardian | Claude deployments | Inventory, permission governance before Claude runs, and policy enforcement | Testing those controls through red teaming |

Checkmarx One and Rubrik Code Guardian both look at code, but Rubrik's product is described as working on a secure copy of the repositories and searching for attacks that take several steps. Chainguard Harness builds the application and then probes it while it is live.

Cyera Agent Guardian has a different subject from the other three, because it concerns Claude deployments themselves. Its policy enforcement reaches prompts, files and tool calls. Red teaming, the practice of attacking one's own defenses to see whether they hold, is how it helps teams test those controls.